A meeting scheduling SaaS that serves many customers has to let each person authorize access to their own Zoom account. It must also create and list that person's meetings, keep their tokens secure, and refresh those tokens automatically when they expire. Zoom User OAuth provides this per-user authorization for a multi-tenant app. The partner-built Zoom plugin in Anthropic's knowledge-work-plugins GitHub repository walks through exactly this scenario in a use-case guide titled "Building a SaaS App with Zoom OAuth Integration".